**Distributing the Claude Desktop app in an MDM deployment**

Getting the app onto enrolled devices is done with whatever software-distribution mechanism the organization normally uses to deploy installers. After that, Claude Desktop picks up the managed configuration at launch and recognizes which inference provider and credentials the administrator configured. Users see the result on the sign-in screen, as a choice to begin in third-party inference mode, called Claude Desktop on 3P.